# Design note: how much each kind of customization asks of you in a Claude Desktop move

In Claude Desktop connected to Claude for Government, the export zip file that moves data between computers handles each kind of customization differently. The follow-up work on the new computer ranges from nothing to reading every command.

**Nothing to do.** Your memory and some app preferences are in the file and need no step after the import.

**Turn them on.** Skills you saved, plugins you uploaded, and scheduled tasks are included. Your organization has to allow a kind before that kind imports, and you then turn on the items you want.

**Inspect first.** Local MCP servers that you added under **Settings > Developer** travel as commands and arguments, provided your organization allows them. Clicking **Add** starts the servers right away, so click it only if you recognize every command. Afterward, enter their environment variable values again.

**Act before you export.** Artifacts that Claude made aren't in the file, apart from the output files that Claude built them from. To keep a design or deck, export it on the old computer first.

One rule governs name collisions. The import is additive: it adds to the data on the new computer and replaces nothing. Suppose the new computer already has a skill with the same name as one in the zip file. The skill on the new computer stays as it is, and the import doesn't update it. Plugins, local MCP servers, and memory notes with matching names are treated the same way.

All of this applies where your organization allows the move and both computers run Claude Desktop 6.6395.0 or later on the same operating system.